# Porting checklist: what to keep and what to replace in the bash handler

Use this list when moving code from Anthropic's Python orchestration mode example for the Claude API into your own agent. In the example, `claude-opus-5-6` requests commands through the Anthropic-defined `bash_20250124` tool. `handle_bash_block` validates each request, and `run_bash` executes it locally.

## Keep

- [ ] **Input checks in order.** Look for `restart` in `block.input` first; the example answers "Shell restarted." with no error. Next, refuse a `command` that is absent, empty or not a string, returning "bash error: no command was provided." as an error.
- [ ] **Credential removal.** The command line begins with `env -u ANTHROPIC_API_KEY -u ANTHROPIC_AUTH_TOKEN`.
- [ ] **`--norc`.** Bash is started with this flag because `~/.bashrc` could export the same credentials again.
- [ ] **A time limit.** `subprocess.run` receives `timeout=BASH_TIMEOUT_SECONDS`, set to 60. `subprocess.TimeoutExpired` is caught and reported as an error result.
- [ ] **An output limit.** Stdout and stderr are combined, stripped and truncated so that a runaway command can't flood the context window:

```python
output = (proc.stdout + proc.stderr).strip() or "(no output)"
if len(output) > TOOL_RESULT_MAX_CHARS:  # 8000
    output = (
        output[:TOOL_RESULT_MAX_CHARS]
        + f"\n(truncated at {TOOL_RESULT_MAX_CHARS} chars)"
    )
```

## Replace

- [ ] **The per-call subshell.** The example opens a fresh one each time, while the `bash_20250124` contract describes a persistent session. Production code should use a long-lived shell so that the working directory, the environment and the `restart` action behave as documented.

## Do not assume

- [ ] **Isolation.** `run_bash` is labeled example code only. The items under Keep do not add up to a sandbox, and commands run with the permissions of the process that launched the script.